A partner with a stack of new-name requests to review is tired of memos that bury the finding under paragraphs of qualifications. He wants to glance at one and know where things stand.

The `clearance` skill in the ip-legal plugin of Anthropic's claude-for-legal repository sets its tone for that reader: "Crisp, concrete, honest about scope." The lawyer should know in ten seconds what the trademark triage found, what it didn't, and what has to happen before anyone adopts the mark. Claude is told to write no hedging prose, because two fixed elements already do the scope work. One is the guardrail at the top of every output, "This is a first pass, not a clearance opinion." The other is the "this skill does not conclude" line on likelihood of confusion.